A customer's Enterprise Frontier Safeguards (EFS) status may have moved on by the time a platform processes a status change webhook on Claude Platform. The handler for `user_profile.program_status_updated` fetches the user profile and bases its action on the `programs.efs` value found there, which C# and Go call `Programs.Efs`. A deleted profile shows up as a 404 error on that fetch. The identifier of the profile to request comes from the event's `data.user_profile_id`.